Fifteen wedding couples are waiting on venue shortlists from an event-planning app. The developer has already described the research helper and chosen where it should run, yet no work has begun, and she is unsure which object represents "the job for this couple."

That object is the session in Claude Managed Agents, Anthropic's beta agent harness. A session is a running agent instance within an environment. It performs a specific task and generates outputs. The agent (model, system prompt, tools, MCP servers and skills) and the environment (the configuration for where sessions run) are definitions; the session is the part that does the work.

To launch one, she references her agent and her environment configuration, then sends the couple's request as an event. The agent is referenced by ID across sessions, so all fifteen shortlist sessions can point to the same agent.